Twelve programmers at a robotics firm use Claude Code, and the team lead currently divides the monthly total by twelve. She wants real figures for each person.

The cost endpoint of the Usage and Cost Analytics API, which is in beta, provides them. Call it with a product filter and a grouping by actor to get a per-user breakdown:

```text
products[]=claude_code&group_by[]=actor
```

If she later wants cost by API key, the grouping changes to `api_key_id`:

```text
products[]=claude_code&group_by[]=api_key_id
```

The legacy cost endpoint, `/v1/organizations/cost_report`, groups costs by workspace or description, so these parameters go to the newer Analytics API. A second option is the Claude Code Analytics API, which provides per-user estimated costs along with productivity metrics. It suits a lead who wants to view spending next to measures of productivity, bearing in mind that its costs are estimates.